Rosa runs a small flower shop and spends her mornings copying text from a chat window into her iPhone's apps: a supplier email here, a delivery reminder there, a calendar entry for a wedding order. The Claude iOS app removes that copying. It connects to the device's system apps (Messages, Mail, Calendar, Maps, Reminders and Location Services) and to compatible third-party apps, so Rosa can ask Claude in one conversation to draft a message or email, create a calendar event, find a location or manage a reminder.

She doesn't need a particular subscription, because the integration is supported on all Claude plans. Two exceptions apply. Health features, which read Apple Health data, are in beta, US only, and require a Pro, Max or Ultra plan. Members of Team or Enterprise plans can't use the location tool at this time.